**Does `cache_control` work on non-text blocks like a compaction summary?**

*Q: I always assumed cache breakpoints only went on text blocks. After the Claude Messages API condenses my conversation, I get a block of type `compaction`. Is that block off limits for caching?*

A: No, the block accepts a breakpoint. Threshold compaction (beta, header `compact-2026-01-12`) summarizes older context once input tokens reach a trigger, and it is compatible with prompt caching. When you pass the `compaction` block back in an assistant message, set `cache_control` on the block itself and the summarized content gets cached:

```json
{
  "role": "assistant",
  "content": [
    {
      "type": "compaction",
      "content": "[summary text]",
      "cache_control": { "type": "ephemeral" }
    },
    { "type": "text", "text": "Based on our conversation..." }
  ]
}
```

The field sits next to `type` and `content`, at the same level.